A retail group has a parent organization with a child organization for each brand. Its developer uses the parent's key for group-wide Claude spend reports. When she adds a breakdown by the cost labels on each project, the call returns `400`.

Those labels are project tags, and she is querying them through the Usage and Cost Analytics API (reporting by project and project tag is in beta, header `analytics-usage-cost-2026-08-24`). The API rejects a request that groups by project tag when it uses a parent organization's key. It also rejects a request that filters by project tag with that key.

She needs each child organization's own Analytics API key instead. Her reporting job can run the tag request once per brand, authenticating with that brand's key each time, and place the results together in her own report.